**Reusing fraud-review retrieval for citations, org charts or supply chains**

A Claude Managed Agent that traces citations, org charts or supply chains can use the same MongoDB retrieval as the Claude Cookbook's fraud-review example. In the `$graphLookup` stage of the Python function `build_graph_pipeline`, replace these two values with the fields of your own relationship:

```python
"connectFromField": "recipient.account_number",
"connectToField": "sender.account_number",
```

The other three patterns adapt just as directly. Text embedded by any model works once `build_vector_pipeline` targets your field. Keyword search needs the searchable paths of `build_lexical_pipeline` set. Leaning toward semantic or lexical results means adjusting the input weights of `$rankFusion` (MongoDB 8.0+) in `build_rank_fusion_pipeline`.